**Q: I run a small service business and I'm trying Anthropic's Small Business plugin. Will the speed-to-lead skill quiz me about which leads I want every time it runs?**

It is written to avoid that. The speed-to-lead skill, part of the Small Business plugin in the GitHub repository anthropics/knowledge-work-plugins, keeps your lead qualification criteria (the rules for which inquiries fit your business) in a reference file, `small-business/skills/speed-to-lead/reference/qualification.md`. The criteria are stored there once and reused on every run. The file opens with an instruction to Claude: "Read this before asking anything." Its stated reason is that re-interviewing the owner about their criteria on every run makes a skill built for speed feel slow.